**Troubleshooting: a Claude Admin API script sends the wrong credential**

*Symptom.* A Python admin script for a Claude Console organization reads the organization's name without trouble. You exported an access token for member changes, yet the script's calls go out with your API key.

*Background.* The Admin API manages an organization's members, workspaces, invites and keys. The default client, `anthropic.Anthropic()`, takes an Admin API key (it starts with `sk-ant-admin...`) from `ANTHROPIC_API_KEY`, or an access token from `ANTHROPIC_AUTH_TOKEN`. An Admin API key alone is enough for this check, which returns the organization's `id` and `name`:

```python
import anthropic

client = anthropic.Anthropic()
organization = client.organization.retrieve()
print(f"id: {organization.id}")
print(f"name: {organization.name}")
```

The same call works with a token too, so its success doesn't tell you which credential was sent.

*Cause.* Both variables are set. In that situation the SDK and the `ant` CLI both send the API key, and the token goes unused. By default, sensitive actions in a Claude Console organization, such as inviting a member, accept only an `org:admin` access token.

*Fix.* Run `unset ANTHROPIC_API_KEY` in the admin shell and keep `ANTHROPIC_AUTH_TOKEN` exported. Then run the calls that invite, add, change or remove people, such as these:

```python
client = anthropic.Anthropic()

user = client.organization.users.update(
    "user_01WxYzAbCdEfGhJkMnPqRsTu", role="developer"
)
print(user.id, user.role)

removed_user = client.organization.users.remove("user_01WxYzAbCdEfGhJkMnPqRsTu")
print(removed_user.id)
```

The first call sets an organization member's role to `developer`. The second takes a member out of the organization.